**How much context do MCP servers' usage notes consume? (TypeScript Agent SDK)**

Connected MCP servers can supply usage notes, called MCP server instructions, and Claude Code places them in the session's context, where they take up tokens. An application built on the TypeScript Agent SDK can measure that cost by calling `getContextUsage()` and looking through the `categories` totals in the response. The token count for these notes sits in the row named `mcp_instructions`. On Agent SDK v0.3.304 or later, rows carry an `id`, and `mcp_instructions` is the value for this one.